How many models did a request pass through? Taking the length of the per-attempt usage list can give too high an answer. With the Claude API's server-side fallback beta, a single attempt leaves several entries when it runs server tools. Every entry states its `type` and `model`, along with `input_tokens`, `output_tokens`, `cache_read_input_tokens` and `cache_creation_input_tokens`, so the `model` values show which models took part. The list in question is `usage.iterations` on the response.